**Q: I'm writing my own parser for Claude API streaming over raw HTTP. In what sequence should I expect the events for an ordinary text reply?**

For a simple text response, the Server-Sent Events (SSE) stream runs in this order:

1. `message_start` opens the message and carries its metadata.
2. `content_block_start` begins the text block.
3. `content_block_delta` delivers incremental text, firing for each token or chunk.
4. `content_block_stop` closes the block.
5. `message_delta` reports `stop_reason` and usage.
6. `message_stop` marks the message as complete.

Both `message_start` and `message_stop` fire once, at the beginning and at the end. Note that `message_delta` follows `content_block_stop`, so keep reading after the text block closes if you need the stop reason or the token usage.